**Our company already has a commitment with Anthropic. Can we put that toward buying monday?**

Yes. monday, the AI workspace powered by Claude, is available to buy through the Claude Marketplace, and its listing says: "If you have an existing Anthropic commitment, you can apply it here." The condition is that the commitment already exists, which matches your situation. To get started, the listing offers a "Request to buy" option, and it invites organizations to contact the team to find the right path for them. The listing does not state a price for monday.